**Microsoft Foundry + Claude + PDFs by file ID. Supported?**

Yes, under one condition. Claude's PDF support is stable on Microsoft Foundry, but a `file_id` source needs a Hosted on Anthropic deployment. A `file_id` is the identifier of a file uploaded through the Files API, which a `document` content block can reference so that the PDF's contents don't travel in the request payload. If your Foundry deployment is not the Hosted on Anthropic kind, that route is unavailable to you. Since the Files API is the usual choice for large PDFs and for PDFs you reuse, check your deployment type before designing around it.